A language tutoring app keeps sessions going for weeks. To hold the history down, its backend periodically sends Claude Fable 5.1 the request "summarize this chat" and swaps the result in. Students notice the tutor forgetting that they asked for no English translations.

Replacing a long conversation with a summary is called compaction, and this app performs it on the client side, in its own code. Claude Fable 5.1 responds well when told explicitly what the summary has to retain. Claude Platform's server-side compaction already does this, so the job of supplying such an instruction falls on developers who compact on the client.

The tutoring team should replace its one-line request with Anthropic's summarization instruction, which lists what to preserve. One of its six items addresses their symptom directly:

```text
(3) anything that was asked for, decided, agreed, ruled out, or established as a preference, constraint, or boundary — stated exactly
```